`POST /cobrowse-token` is the Express endpoint built in the first implementation step, "Set Up Authentication Server", of the Zoom plugin's customer support co-browsing guide (anthropics/knowledge-work-plugins). It takes four values from the request body: `role`, `userId`, `userName` and `caseId`. The handler signs a JWT (JSON Web Token), records the session by calling `logCobrowseSession`, and responds with the token as JSON. The outline below leaves out the signing code.

```javascript
app.post('/cobrowse-token', (req, res) => {
  const { role, userId, userName, caseId } = req.body;
  // payload built and token signed here
  logCobrowseSession(caseId, userId, role);
  res.json({ token });
});
```